At a bike-share operator, every configuration edit reaches the cluster at once through Argo CD. A developer has found that the connection between Claude and the fleet maintenance tools points at the wrong identifier, and his usual habit is to commit the fix and let it roll out.

Correcting an MCP tunnel domain or ID in Claude Enterprise requires the edit to stay undeployed for a while, since credentials for the correct tunnel may be needed first. Argo CD's automated sync deploys each edit immediately, so he turns it off before touching any value.

Argo CD installs need one more preparation. He writes down the current value of `setup.skip`, then sets `setup.skip` to `false`. With sync off and that setting handled, an Owner reads the right values from the correct tunnel's page in claude.ai, and the developer edits `tunnel.domain` or `tunnel.id` in the Helm values.